Ingrid, a software engineer at a shipping broker, sends one request to prepare a Slack channel for Claude and configure it in the same go. The response is an error about her configuration. She wonders whether the channel was set up at all and how to refer to it now.

Her request was `POST /v1/organizations/claude_tag/slack_channels`, the Claude API's beta Organization endpoint that sets a Slack channel up for Claude Tag. Its optional `settings` is applied as an update applies it, and setting the channel up and applying `settings` are two steps. When the second step is refused, the response is the refusal, yet the channel stays set up with every setting unset.

The error's `details.slack_channel_id` holds the channel's identifier. Ingrid reads it there, corrects her values, and can change the channel's stored settings with the update call:

```
POST /v1/organizations/claude_tag/slack_channels/{id}
```